**Three, three, three, and one: the Foundry difference**

Before choosing a host on Microsoft Foundry, compare your model with this group: three Claude Fable versions (5.2, 5.1, 5), three Claude Mythos versions (5.2, 5.1, 5), three Claude Opus versions (5.6, 4.7, 4.6), and Claude Sonnet 4.6. None of the ten is listed under Azure hosting for adaptive thinking, the feature that lets Claude size its reasoning to each request. A match points to Microsoft Foundry (hosted on Anthropic), which supports all ten through the Messages API.